**Q: Which programming languages have an official language server plugin for Claude Code?**

The plugins reference of the claude-automation-recommender skill (in the claude-code-setup plugin, anthropics/claude-plugins-official) lists eleven official language server (LSP) plugins:

- typescript-lsp: TypeScript/JavaScript
- pyright-lsp: Python
- gopls-lsp: Go
- rust-analyzer-lsp: Rust
- clangd-lsp: C/C++
- jdtls-lsp: Java
- kotlin-lsp: Kotlin
- swift-lsp: Swift
- csharp-lsp: C#
- php-lsp: PHP
- lua-lsp: Lua

Two of them cover a pair of languages: typescript-lsp serves both TypeScript and JavaScript, and clangd-lsp serves both C and C++. Each is installed by its name, as in `/plugin install rust-analyzer-lsp` for Rust.